Risk detection is a feature of self-hosted Claude Managed Agents that reviews agent sessions and flags the risky ones. Each run, called a check, covers sessions from the last 28 days, and only for the agents that an administrator selected. The feature works with four inference providers: the Claude API, Amazon Bedrock, Claude Models on Google Cloud (Google managed), and Microsoft Foundry.